# Code review: handling refused customer-paid requests

This Python helper comes from a platform that uses linked billing (beta), where a customer's Claude Console organization is linked to the platform's app and pays Anthropic directly for requests marked customer-paid.

```python
def next_step(status):
    if status == 403:
        return "mark customer as unlinked"
    if status in (402, 503):
        return "show billing error"
    return "fail"
```

**403 is read too narrowly.** Anthropic sends your app no notification when a customer unlinks, so a 403 may be the first sign. It can also mean that the customer can't be billed for some other reason. Check the Link status on the Console's User profiles page. Linked only says that the link exists, and an out-of-credit customer or one at its spend limit is still refused.

**402 and 503 need different handling.** A 402 means the customer has reached its spend limit or can't currently be billed, for example because it is out of credits or suspended. Ask the customer to check limits and billing in the Claude Console. A 503 means Anthropic can't confirm right now whether the customer can be billed. Retry with backoff and show the customer no error.

**400 has a linked billing cause too.** Customer-paid requests can't use billable code execution and return 400. Send those as platform-paid.

```python
def next_step(status):
    if status == 402:
        return "ask customer to check limits and billing"
    if status == 403:
        return "check link status"
    if status == 503:
        return "retry with backoff"
    return "fail"
```

**The fallback is missing.** A request refused because the customer can't be billed isn't charged to you. You can pause the feature until the customer acts, or resend the request as platform-paid and tell the customer how long you will cover the usage.